Cutting and trimming footage, then adding motion effects, animated titles, hooks and transitions, is work that can be handed to agents, according to HeyGen's entry in the Claude marketplace. The user's part at the start is to bring the footage. HeyGen offers this workflow through HyperFrames, its connector that lets Claude edit video.